# Decision guide: personal or work account for Claude's Microsoft 365 connector

Claude's Microsoft 365 connector searches, analyzes, and acts on content in SharePoint, OneDrive, Outlook, and Teams. Free, Pro, Max, Ultra, Team, and Enterprise plans all include it, but the kind of Microsoft account that you connect decides which services you get and who has to be involved.

**Which plan are you on?** Team and Enterprise accept only work or school accounts. Free, Pro, Max, and Ultra also accept a personal Microsoft account, for example an Outlook.com, Hotmail, Live, or MSN account.

**Who has to set it up?** A personal account needs no administrator. A work or school account depends on the organization finishing setup first. A Microsoft Entra Global Administrator approves the connector for the Microsoft organization, and this holds on every plan. On Team and Enterprise, an Owner or Primary Owner also adds the connector in Claude.

**Is a personal account enough?** It connects two services:

| Service | Search | Changes |
| - | - | - |
| OneDrive | Your own OneDrive, plus shared items you've added to it | Create, update, move, rename, and delete files |
| Outlook | Your email and calendar | Draft, send, and organize email, move messages to Deleted Items, manage calendar events, and send invitations to attendees |

**What does a personal account leave out?** It doesn't cover SharePoint, Teams, or meeting transcripts. It also lacks mail filters, automatic replies, shared mailboxes, shared calendars, and finding times when other people are free.

Someone on Pro who wants help with a Hotmail inbox and their own OneDrive files can connect the personal account alone. Someone on Pro who needs Teams discussions has to use a work or school account, which means getting the Microsoft Entra Global Administrator's approval.